Flume's plugin for Claude can price whole project documents. Its marketplace listing on claude.com names three kinds: spec lists, finish schedules and bid packages. This pricing belongs to the plugin's broader purpose, which is finding and pricing ceramic and porcelain floor and wall tile and vinyl flooring for projects in the US.